# Onboarding letter: before you touch the chat worker

Welcome to the team. Our chat worker talks to Claude through message threads, a beta feature of the Messages API in which the server keeps the conversation briefly and each turn uploads only what is new. Here is what I wish someone had told me.

We never build the `thread` field ourselves. Anthropic's SDKs ship a thread helper, which is the preferred route, and in Python and TypeScript it comes from `client.beta.messages.thread(...)`. It puts the beta header on our requests and creates the thread when the first turn goes out.

If that method is missing on your machine, look at your SDK version. The helper, the `thread` request parameter and the tool runner's `thread` option begin at these releases:

| Language | First release |
| --- | --- |
| C# `Anthropic` | 13.2.0 |
| Java | 3.2.0 |
| Go `github.com/anthropics/anthropic-sdk-go/v2` | v2.2.0 |
| Python `anthropic` | 2.2.0 |
| Ruby | 2.2.0 |
| PHP | 1.2.0 |
| TypeScript `@anthropic-ai/sdk` | 1.2.0 |

Rust is the exception. Its SDK accepts the `thread` parameter, but there is no helper to go with it.

You may wonder why we write every message to our database when the helper already tracks the conversation. The helper does hold the complete history, and it uses it to replay once when the API returns `thread_not_found`, `thread_already_continued` or `thread_continue_in_flight`. All of that history is in memory, though. Our workers restart on each deploy while customers are still mid-chat, and the helper's copy disappears with the process. The database rows are what let a fresh worker send the full conversation again, so please leave those writes in place.